**`curl -N` streaming test for a Claude Code LLM gateway (Bash or Zsh)**

This `curl -N` command sends a streaming request to an LLM gateway's `/v1/messages` endpoint to verify a Claude Code rollout. Run it from a developer machine, with the real gateway address and developer key filled in:

```bash
curl -N -X POST "https://llm-gateway.example.com/v1/messages" \
  -H "Authorization: Bearer <developer-key>" \
  -H "anthropic-version: 2023-06-01" \
  -H "content-type: application/json" \
  -d '{"model": "claude-sonnet-4-6", "max_tokens": 16, "stream": true, "messages": [{"role": "user", "content": "count to 3"}]}'
```

The PowerShell form keeps these headers but stores the JSON in `$body`, pipes it to `curl.exe -N`, and uses `--data-binary '@-'` in place of `-d`.